A developer running a customer-support bot on the Claude API has two candidate system prompts and a spreadsheet showing that prompt B scores higher on her test set. She is about to ship B. What she has not done is confirm that the test set measures what she thinks it does.

Her test set is an eval: a collection of cases, scaffolding that runs them, and a grader that scores each output. Before an eval is trusted to say which model, prompt or configuration is better, it should be checked for soundness. A broken eval does not look broken. It produces confident-looking numbers that point in the wrong direction, so B's lead could come from a defect. She should hold the release and audit the cases, harness, metrics, grader and signal strength first.